**Q: I launched Claude Code with `--allowedTools` for npm commands, but they aren't pre-approved for my teammates in split panes. How do I fix that?**

Claude Code doesn't pass `--allowedTools` to a split-pane teammate (an agent team member running in its own pane), so an action you allowed with that flag alone isn't pre-approved there. Put the rules under `permissions.allow` in `--settings` when you start the lead session instead:

```bash
claude --settings '{"permissions":{"allow":["Bash(npm *)"]}}'
```

Rules given this way apply to the lead and to each split-pane teammate for that session. In-process teammates don't have this gap, since they run under the lead's live allow and deny rules. Agent teams are experimental and need `CLAUDE_CODE_EXPERIMENTAL_AGENT_TEAMS=1`.